**Quiet-agent reminder pattern: models and ZDR**

The quiet-agent reminder pattern asks Claude for a progress update after several silent tool-calling steps, and its beta header is `thinking-display-updates-2026-08-18`. The supported models are `claude-fable-5-2`, `claude-mythos-5-2`, `claude-fable-5-1`, `claude-mythos-5-1`, `claude-fable-5`, `claude-opus-5-6`, `claude-opus-5-5`, `claude-sonnet-5-6` and `claude-sonnet-5-5`. It is eligible for zero data retention (ZDR), with restrictions that apply to Covered Models.